Anthropic's eval-audit-and-sweep skill tells Claude to close a sweep with a recommendation of one or two sentences, not a table. The skill offers this as sample wording, so the figures illustrate the format:

> For this eval, `claude-sonnet-4-6` with `effort=medium` and thinking off reaches the same 94% pass rate as Opus at roughly one-third the cost per success ($0.021 vs $0.068) and half the latency. Consider Opus only if the 6% it additionally solves are disproportionately high-value.